`claudeCode.attachSelection`, the Attach Selection setting, is a VS Code setting for the Claude Code extension. By default, Claude sees the text you select in the editor. Turning this setting off stops the extension from sending your selected text automatically. The setting requires Claude Code v2.1.300 or later.